**Showing and hiding a screen share as it begins and ends**

A Windows application using the Zoom Video SDK should display a screen share when it begins or resumes and release it when it ends. In the Zoom plugin's `video-sdk/windows` skill, `shareCanvas` is the canvas from the share action's `getShareCanvas()` and `shareWindow_` is the window used for the share. Displaying uses this call:

```cpp
shareCanvas->subscribeWithView(shareWindow_, ZoomVideoSDKVideoAspect_Original);
```

Releasing uses this one:

```cpp
shareCanvas->unSubscribeWithView(shareWindow_);
```

The first call answers a status of `ZoomVideoSDKShareStatus_Start` or `ZoomVideoSDKShareStatus_Resume`, and the second answers `ZoomVideoSDKShareStatus_Stop`.